**`max_tokens` versus `model_context_window_exceeded`: same fix?**

*Both sound like "ran out of room." I'm streaming large documents into a Claude tool with eager input streaming.*

They share one rule and need different remedies. The shared rule: neither is `tool_use`, so run no tool. With `eager_input_streaming` on, either stop can leave a tool call's input cut off, and the remainder usually parses as a valid partial object.

The remedies:

- **`max_tokens`**: send the request again with a higher `max_tokens` value.
- **`model_context_window_exceeded`**: shorten the conversation.

Read `stop_reason` on the finished response and branch on it. Only a response that ends with `stop_reason == "tool_use"` should lead to executing the tool.